The 8am MyCase plugin's listing in the Claude marketplace suggests sample prompts, using sample case names, for working with MyCase, 8am's legal practice management software. One is "What's on my calendar this week, and which of my cases have deadlines coming up?" Another is "Catch me up on the Johnson case: status, recent notes, open tasks, and what's been billed so far." A third is "Find the signed engagement letter for the Smith matter and pull out the fee terms."